Stored activity IDs, the `id` values that a Security posture integration keeps for deduplicating reads of Anthropic's Compliance API Activity Feed, have a deletion rule tied to the daily 15-day re-read. Record the start time of every daily re-read that completes. An `id` may be deleted only if you stored it more than 16 days before the latest of those recorded starts. The age is measured from when you stored the `id`.